**Q: Is the Apple Foundation Models Swift package basically Anthropic's Swift SDK for the Messages API? And is OpenAI SDK compatibility another full client?**

Neither is a general-purpose Messages API client. Both belong to the category Anthropic calls libraries and integrations, which expose Claude through another framework's API surface. The Apple Foundation Models library is a Swift package for Apple's `LanguageModelSession` API, so you reach Claude through Apple's interface. OpenAI SDK compatibility lets you use Claude through the OpenAI SDK surface. These suit code written against one of those frameworks. For a general-purpose Messages API client, use one of Anthropic's client SDKs, available for Python, TypeScript, C#, Go, Java, PHP, Ruby, and Rust (in beta).